**Update Plugin (Claude API, beta)**

Update Plugin is a beta endpoint of the Claude API that changes which stored version of an organization-owned Plugin is served to members, for example to roll back to an earlier one. Calling it pins the served version. After that, later uploads through the API are stored but no longer change what is served. Pinning cannot currently be undone, either through the API or in claude.ai.

```http
POST /v1/organizations/plugins/{plugin_id}
```